A wedding-planning assistant on the Claude API passes its tests, yet couples complain that it feels unreliable. The tests are single questions about seating charts. Real couples chat for long stretches about budgets, vendors and changing guest lists.

A realism check for an eval has two parts. The first is distribution: take a handful of cases and compare them with production traffic. Here, seating questions are overrepresented and vendor questions are absent. The second is interaction shape, meaning whether the exchange is single-turn, long multi-turn or agentic. A single-turn eval won't capture effects that appear only in long multi-turn or agentic settings. The reverse holds as well, so a suite of long conversations can miss effects specific to single-turn use.

The developer should run both comparisons and name any obvious divergence up front when sharing results.